`otel.Tracer("my-service")` gives Go code an OpenTelemetry tracer, and its `Start` method returns a `ctx` together with a `span`. Each return value has a task when the Anthropic Go SDK is involved. The returned `ctx` is passed to the SDK call, which makes the SDK span nest under the application's span. The `span` is closed by the application with `defer span.End()`.

```go
ctx, span := otel.Tracer("my-service").Start(ctx, "summarize_issues")
defer span.End()

message, err := client.Messages.New(ctx, params)
```